# Annotated Listing: Headers for a Traced Raw HTTP Request to the Claude API (Python)

The listing below prepares headers for a Claude API request that will be sent without the Anthropic SDK, and ties that request to the caller's OpenTelemetry trace.

```python
import os

from opentelemetry.trace.propagation.tracecontext import TraceContextTextMapPropagator  # (1)

headers = {
    "x-api-key": os.environ["ANTHROPIC_API_KEY"],  # (2)
    "anthropic-version": "2026-10-21",
    "content-type": "application/json",
}
TraceContextTextMapPropagator().inject(headers)  # (3)
```

**(1) The import.** The propagator class comes from `opentelemetry.trace.propagation.tracecontext`.

**(2) The request headers.** The dict starts with three entries: the API key read from the `ANTHROPIC_API_KEY` environment variable, `anthropic-version` set to `2026-10-21`, and a JSON content type.

**(3) The injection.** `inject` adds a `traceparent` entry to the dict it is given. The value comes from the *trace context* of the active span, meaning the span that is current when the line runs. That header is what links the request to your trace, so send the same `headers` dict with whatever HTTP client you use.

## When this listing applies

Use it for raw HTTP and for any client other than the Anthropic SDK. Code that does go through the SDK is connected differently: it makes its call from inside one of the application's own spans. In that arrangement the trace is nested three deep, with the application's span enclosing the SDK span and the SDK span enclosing the Claude API span.